**Pinned Opus 4.6 in Claude Code, only getting 200K context. Why?**

That is the default for Opus 4.6. In Claude Code, a pinned model ID gets a 1M token context window automatically when it matches a model with a native 1M window, such as Opus 4.8 or Sonnet 5. An ID that matches another model gets 200K.

Opus 4.6 and Sonnet 4.6 can both be raised to 1M by appending the `[1m]` suffix to the ID in the environment variable that pins the model:

```bash
export ANTHROPIC_DEFAULT_OPUS_MODEL='claude-opus-4-6[1m]'
```

For Sonnet 4.6, add the same suffix to the ID in `ANTHROPIC_DEFAULT_SONNET_MODEL`. A pin matched to Opus 4.8 or Sonnet 5 needs no suffix, since those models already start at 1M.